**No error, no charge, no earlier reasoning**

Send a Messages API conversation from Claude Fable 5.2 back to Claude Fable 5.1 and three things follow. The call completes normally. The newer model's reasoning is dropped by the API. The input tokens that were dropped don't appear on the bill. The opposite move, from Claude Fable 5.1 up to Claude Fable 5.2, keeps the earlier reasoning. The cause is one-way compatibility of thinking blocks: Claude Fable 5.2 reads both its predecessor's and its own, while Claude Fable 5.1 can't read the 5.2 ones.